**Self-test: setup order and roles for Enterprise Frontier Safeguards**

Answer these four exercises on Enterprise Frontier Safeguards (EFS), in beta on Claude Platform on AWS, then check below.

1. Where is EFS set up, and in which parts?
2. An admin without a Legacy Zero Data Retention (ZDR) arrangement has no bucket yet. What comes first?
3. How does the order differ with a Legacy ZDR arrangement?
4. Match each task to a person: creating the Amazon S3 bucket, attaching a key, handling Safety Cases.

**Answers**

1. It is set up in the Claude Console, opened from the AWS Console. The parts are adding cloud resources (buckets and encryption keys), turning on EFS for a workspace, and checking the setup. Planning precedes them because some choices are irreversible.
2. The workspace comes first, created on the Workspaces page with the **Enterprise Frontier Safeguards** card unselected, since the card needs a bucket that is added afterward. The workspace should receive no requests until EFS is on.
3. The bucket leads and must pass **Test setup**. The admin then creates the workspace on the Workspaces page, selecting the card and choosing the bucket under both storage settings. An own key, if wanted, is created, registered, and attached on the workspace's Data retention page, and the setup check follows. An unselectable card or bucket, or a creation that doesn't finish, goes to the Anthropic account team.
4. A cloud admin creates the bucket by running a setup file from the Claude Console, which also creates a key and gives Anthropic access. An Organization Admin attaches any key, connects the bucket, and turns on EFS per workspace. The organization's reviewers review Safety Cases.